Claude has just drafted brand files for Hiro, a freelance-turned-staff presentation designer, and he wants them installed on his laptop without digging through folders.

In Claude Desktop on third-party (3P) 20.10192.0 or later, Claude can deliver a drafted design system (the colors, type, logos, and rules it follows for designs and decks) as one file. Hiro clicks **Save plugin** on that file's card, and the design system appears under **Settings > Design systems** on his computer. When the card has no **Save plugin** button, he adds the drafted folder instead.

The same versions offer a second starting point. In **Settings > Design systems**, he can click **New design system** and select **Using Claude**. Neither **Using Claude** nor **Save plugin** is available where an administrator sets `userPluginUploadsEnabled` to `false`.